**Blocked plugin MCP servers**

**Blocked plugin MCP servers**, on the Enterprise Admin Console's **Connectors** page under **Desktop 3P**, lists URLs of remote Model Context Protocol (MCP) servers that Claude Code in the terminal won't connect to. The block also covers matching servers that developers add themselves. Timing matters: if a server that the developer added is already running when an administrator blocks it, that server keeps answering in that session.